The finance dashboard of a language-tutoring app multiplies every input token by one rate, and the totals stopped matching reality once the team began reusing a stored lesson plan across requests. The mismatch comes from Claude API prompt caching, which prices input in three groups, each reported separately in `response.usage` in the TypeScript SDK.

Tokens written to the cache appear in `cache_creation_input_tokens` and cost about 1.25x the normal input price. Uncached tokens appear in `input_tokens` and cost full price. Tokens served from the cache appear in `cache_read_input_tokens` and are discounted, at a price that differs by model.

The dashboard should therefore compute three line items per request. The cache-read rate belongs in a per-model setting, because no single multiplier is correct for all models.